**Q: I changed `workspace_id` in my Anthropic provider block to point Terraform at a different workspace, and now the provider stops. Isn't that the setting that picks the workspace?**

As a rule, no. On the Claude API, `workspace_id` is optional in the `anthropics/anthropic` Terraform provider (beta), and the workspace is determined by the credential you run with. If `workspace_id` names one workspace and the credential belongs to another, the provider stops. To work in a different workspace, switch to a credential for that workspace, and either set `workspace_id` to match or leave it out.

One exception exists from provider 0.2.0: an API key that isn't scoped to a workspace, and isn't an Admin API key, acts in whichever workspace `workspace_id` names.